A language school's owner, Tomás, has no idea whether prospective students see his site when they search online or ask a chatbot for recommendations. He also dislikes the thought of explaining his site from scratch each time he asks for help.

The listing for Rampify, an SEO and AI search visibility plugin in the Claude marketplace, says the site is connected once. After that single connection, according to the listing, Claude can do three things. It can see how the site shows up in Google and in AI answers, it can plan what to write or fix, and it can measure what changed. For Tomás, those abilities line up as a sequence: learn where the school currently appears, decide which pages need work, and later look at the effect. He needs a Rampify account, free to start, with his site added.